**Q: What do I take on, and what do I give up, by self-hosting the sandbox for Claude Managed Agents?**

You take on its security. Where the agent's tools run decides who secures the sandbox: Anthropic does in a cloud environment, and you do with a self-hosted sandbox. Isolation and hardening both become your responsibility.

You give up environment variable credentials, which are not available with self-hosted sandboxes.

Two things stay the same whichever you pick. The choice does not change the compliance coverage of Managed Agents, and it does not change how long Managed Agents keeps session history. For this beta product, the recommendation is a cloud environment unless the tools must run on infrastructure you control.